**Getting this 400 on a session update: `budget.max_list_cost must be greater than the session's consumed list cost`. What's the rule?**

The cap you sent is at or below what the session has already consumed. In Claude Managed Agents (beta), `max_list_cost` is the session's budget cap, and list cost is everything the session has consumed, priced at public list rates. A changed cap must be strictly greater than the consumed list cost, so an equal value is rejected too.

The comparison is with consumption, not with the previous cap. The new value can be higher or lower than the current one. For example, a session capped at `"500"` (cents, so $5) that has consumed about 80 cents can be lowered to `"200"`, but an update to `"50"` returns this error.